Devon, an Owner of a logistics company's Claude Enterprise organization, built a workflow for drafting shipment delay notices and sent it out for company use. He then looked for it in the approval queue and found nothing, although every submission from his staff lands there.

Nothing went wrong. When an Owner, or someone whose role has Libraries set to "Can manage," clicks "Publish to org" on their own skill or plugin, the item skips review. It goes into the organization library right away instead of waiting for approval on the "Requests" tab of Organization settings > Plugins & skills.

One condition can delay it. On Enterprise plans with Skill and plugin security scanning turned on, the item is published once it passes that scan for malicious content. Since no second reviewer will see his own work, Devon now checks his files before clicking the button.